An answer that a user has refined in Claude can be saved straight to an entry in a Loopio project. Loopio, the AI-powered RFP (request for proposal) and proposal response platform, states this in its Claude Marketplace listing: "Refine answers and save them to project entries directly from Claude." The capability belongs to the Loopio plugin, where it is listed as "Respond Easily."